A backend engineer is writing a weekly job that records how many tokens each model used in her Claude for Government organization. Her HTTP client is configured to give up after 30 seconds, and the job sometimes stops with nothing to show.

The Analytics API can take close to a minute to respond, so her client's timeout should be at least 60 seconds. The request needs two headers: the admin API key in `x-api-key` and, for as long as the API is in beta, `anthropic-beta`. This request returns token usage for each model:

```http
GET https://<claude-for-government-host>/gateway-api/v1/organizations/analytics/usage?starting_at=2026-10-31T00:00:00Z&ending_at=2026-11-07T00:00:00Z&group_by[]=model
x-api-key: <your-admin-api-key>
anthropic-beta: analytics-usage-cost-2026-08-24
```

She replaces `<claude-for-government-host>` with the domain name in the address of her organization admin portal.